A graduate student, Tomás, wants his long web-search runs to be summarized automatically once they grow large, and he wants control over both the moment and the wording of that summary. He is unsure where in a request those two settings belong.

Both belong in the `context_management` parameter of the Claude Messages API, which configures server-side compaction. The Claude Cookbook's agentic search harness, published June 25, 2026, sets it this way in Python, with `compact-2026-01-12` listed in `betas`:

```python
COMPACT_INSTRUCTIONS = (
    "Your summary MUST begin by restating the user's ORIGINAL QUESTION "
    "verbatim and in full, wrapped in <original_question> and "
    "</original_question> tags."
)  # first sentence of the harness's longer prompt

context_management = {
    "edits": [{
        "type": "compact_20260112",
        "trigger": {"type": "input_tokens", "value": 200_000},
        "instructions": COMPACT_INSTRUCTIONS,
    }]
}
```

The `trigger` field sets the input-token threshold, here 200,000, at which the history gets summarized. The `instructions` field supplies the custom summarization prompt.